Reading a valuation for an acquisition target, a private equity associate notices that nearly all of the company's worth comes from the years beyond the forecast. She wonders how much is too much.

That part of a discounted cash flow (DCF) model is the terminal value, and the dcf-model skill in Anthropic's anthropics/financial-services repository gives a threshold for it: a terminal value above 80% of enterprise value suggests over-reliance on it. She can divide the terminal value's contribution by enterprise value and see whether the share passes 80%.

The skill lists three other terminal value mistakes worth checking in the same pass. One is using the wrong growth method, choosing between perpetuity and exit multiple. Another is setting terminal margins that are inconsistent with steady-state assumptions. The last is applying the wrong discount period to the terminal value.